`EventSendParams` and `BetaManagedAgentsUserMessageEventParams` are the two Java SDK classes used to send a user message to a Claude Managed Agents session. The first is the params object passed to the beta method `client.beta().sessions().events().send`, and the second is the user message event placed inside it. Both are imported from one package, `com.anthropic.models.beta.sessions.events`:

```java
import com.anthropic.models.beta.sessions.events.BetaManagedAgentsUserMessageEventParams;
import com.anthropic.models.beta.sessions.events.EventSendParams;
```